"Where do the seed catalog rules go?" asks a developer building a Python support chat for a garden center. His workaround glues the full instruction text onto every message a customer types, and the history fills with copies.

Anthropic's Streamlit example for a Claude customer support agent writes the instructions into the conversation history a single time. The task instructions, imported from `config.py`, become the first user turn, and a short assistant acknowledgment follows:

```python
import streamlit as st
from chatbot import ChatBot
from config import TASK_SPECIFIC_INSTRUCTIONS

if "messages" not in st.session_state:
    st.session_state.messages = [
        {"role": "user", "content": TASK_SPECIFIC_INSTRUCTIONS},
        {"role": "assistant", "content": "Understood"},
    ]

chatbot = ChatBot(st.session_state)
```

The `if` check adds the pair only when no history exists yet. `ChatBot`, the class that wraps the Anthropic Python SDK, receives `st.session_state`, appends each customer message to that list and sends the list to `claude-opus-5-6`.